Claude model IDs and aliases are exact strings, and the Claude API answers an incorrect one with an error. An ID should therefore be copied as published and never guessed or assembled from a naming pattern. If a model has an alias, the alias is the string to use; `claude-opus-4-8`, for example, is the alias for Claude Opus 4.8. For the latest model information, the Models API, which serves metadata about Claude models, can be queried directly.